A federation rule in Anthropic's Workload Identity Federation links a federation issuer and a set of token claims to a service account. For an Azure managed identity with v2.0 Microsoft Entra tokens, the rule below targets a service account in a workspace, with scope `workspace:developer` and 600-second Claude API access tokens. `<APP_ID>` is the audience app registration's client ID.

```json
{
  "name": "azure-inference-worker",
  "issuer_id": "fdis_...",
  "match": {
    "audience": "<APP_ID>",
    "claims": {
      "oid": "9f8e7d6c-1a2b-3c4d-5e6f-...",
      "tid": "<TENANT_ID>"
    }
  },
  "target": {
    "type": "service_account",
    "service_account_id": "svac_..."
  },
  "workspace_id": "wrkspc_...",
  "oauth_scope": "workspace:developer",
  "token_lifetime_seconds": 600
}
```